**MCP group charter, leadership section: what format?**

Use a Leads/Facilitators table with five columns: Role, Name, Organization, GitHub handle and Term. That format comes from the charter template in SEP-2149, the Final process proposal on MCP group governance created 2025-01-15. Leads head Working Groups, and Facilitators head Interest Groups.

The table is a roster only. You don't need to write out what leaders must qualify for or what they are responsible for, because leadership requirements and responsibilities are defined in the SEP's governance rules (Sections 1.1 and 1.2). Those rules apply to every group automatically and need not be repeated in a charter.